**Does extended thinking still work on Claude Sonnet 4.6?**

*Someone on my team says manual thinking budgets are already rejected everywhere. We run Claude Sonnet 4.6 and Claude Opus 4.6. Do we have to rewrite today?*

Your requests are still valid. Extended thinking, the mode where you set a budget with `thinking: {type: "enabled", budget_tokens: N}`, is accepted by the Claude API on Claude Opus 4.6, Claude Sonnet 4.6, and Claude Mythos Preview. It is deprecated on the Claude 4.6 models, which covers both of yours. For all three models, consider moving to adaptive thinking (`thinking: {type: "adaptive"}`), which lets Claude determine how much to think and reliably performs better in Anthropic's evaluations. Your teammate's warning fits Claude 4.7 and later models, where `budget_tokens` produces a 400 error.